# Briefing: the FreshBooks connector for Claude

**What it is.** The FreshBooks connector links Claude to a user's FreshBooks account so that questions about business finances can be asked in plain language. It is listed in the Claude marketplace at claude.com/marketplace/plugins/freshbooks, under the tagline "Ask Claude how your business is really doing — straight from your FreshBooks financials". The listing says that answers are pulled directly from the FreshBooks account, and it invites users to skip spreadsheets and log-ins.

**Profitability.** A business owner can ask Claude how profitable the business was last month, last quarter or all year. According to the listing, the reply is a breakdown of revenue, expenses and profit, and the owner has no reports to run and no dashboards to dig through.

**Revenue and cash.** The listing also describes a real-time read on money coming in and going out. It gives three requests that a user can make of Claude here: compare periods, flag slow months, or summarize the overall cash position.

**Its limit.** The connector is read-only. In the listing's words, "it answers questions about your business, it doesn't make changes on your behalf." The financial data stays exactly where it is, and Claude's role, as the listing describes it, is to help the user make sense of that data faster.